An activity in Salesforce that points to no person and no deal is orphaned, and nobody viewing the deal will see it. To avoid that, Anthropic's `crm-autopilot` skill (small-business plugin) falls back to the contact whenever the deal cannot be resolved, and tells the owner the deal is unset. Salesforce accepts this, as it accepts a deal-only activity: the person link (a Contact or Lead `Id`) and the deal link (an Opportunity or Account `Id`) can each appear alone. Only one combination is restricted, since a Lead as the person means the other link must be empty. The two links are `WhoId` and `WhatId`.